**Q: I do contract intake every week. How do I keep my policy and field list from having to be set up again each time in Claude Cowork?**

Create a project from your revenue recognition (rev-rec) folder. In Claude Cowork, a project made from that folder keeps three things attached: the accounting policy, the list of ASC 606 fields you extract, and the standard-deal patterns that determine which contracts count as ordinary. Those are the materials Claude relies on in contract to ledger extraction, where it fills the intake sheet from executed contracts and flags the ones that don't match a standard pattern for your review before booking.